**Two code execution tool types in the Claude C# SDK**

The Anthropic C# SDK names many tool classes with a date suffix, and two features that involve code execution are written with different ones. Agent Skills use `CodeExecutionTool20260521`. Programmatic tool calling uses `CodeExecutionTool20260120`. Both features are non-beta, which means their requests go through `client.Messages.*` with types from `Anthropic.Models.Messages`.

For Agent Skills, the skills are declared on a `ContainerParams` object by setting `Skills = [new SkillParams { ... }]`, alongside `CodeExecutionTool20260521`. Retrieving the output takes two calls. First, `client.Files.Download(fileId)` returns a response. Second, `ReadAsStream()` on that response gives access to the contents.

Programmatic tool calling has a different set of companions. Besides `CodeExecutionTool20260120`, code for it works with `ToolResultBlockParam` and `ContentBlockParam`.

| Feature | Code execution type | Other key types | Client path |
|---|---|---|---|
| Agent Skills | `CodeExecutionTool20260521` | `ContainerParams`, `SkillParams` | `client.Messages.*` |
| Programmatic tool calling | `CodeExecutionTool20260120` | `ToolResultBlockParam`, `ContentBlockParam` | `client.Messages.*` |

Since the two class names differ only in their digits, checking them against the installed package is useful. One shell command searches the assembly for matching names:

```bash
strings ~/.nuget/packages/anthropic/*/lib/*/Anthropic.dll | grep -i CodeExecutionTool
```

This search is fast and sufficient for finding class and property names. Writing a reflection program and starting it with `dotnet run` is the slower route, because the first compile takes a long time. A mistaken member name is caught sooner by compiling the real program, which reports `error CS1061: 'X' does not contain a definition for 'Y'` in a few seconds.